Overnight, a warehouse company runs a script that sends thousands of product descriptions to Claude for rewriting. The script quits at the first failed call, and the developer often arrives to find the job only partly finished.

Some Claude API failures are worth another attempt. Three HTTP status codes are retryable:

- 429 `rate_limit_error` means too many requests. It is retryable unless a monthly spend cap caused it.
- 500 `api_error` signals a service issue on Anthropic's side.
- 529 `overloaded_error` means the API is temporarily overloaded.

The script should catch these three codes and resend the same item instead of exiting. It needs one exception: a 429 that comes from a spend cap should end the run, because that case is not retryable. Codes 400, 401, 402, 403, 404 and 413 are not retryable either.